**From pilots to AI-native retail operations**

Anthropic's guide "The Enterprise AI Transformation Guide for Retail" distinguishes between isolated pilots and what it calls AI-native operations. Getting from the first to the second, the guide argues, requires reimagining entire workflows around AI capabilities rather than implementing point solutions. It adds an observation about how adoption spreads: organizations that achieve breakthrough results in one function use those wins to catalyze adoption across the enterprise.

Three deployments of Claude illustrate the argument. They come from a global e-commerce platform (Shopify), a global beauty company (L'Oréal) and a Korean home shopping operator (Lotte Homeshopping), and each serves a different group of users.

At Shopify the users are merchants. Claude powers Sidekick, Shopify's AI assistant, which gives conversational commerce guidance. Sidekick walks new merchants through setup, helps them optimize listings and surfaces growth opportunities from business data.

At L'Oréal the users are employees with questions about business data. Claude acts as the main orchestrator of 15+ specialized agents that together turn natural-language questions into insights and visualizations. The components it coordinates include semantic API agents, data retrieval systems, and agents dedicated to calculations, product master data and geography master data.

At Lotte Homeshopping the users are partner suppliers. They work with Moni, an AI assistant powered by Claude through Sendbird and available 24/7. Moni answers quality assurance (QA) inquiries, validates test documentation, guides partners through regulatory requirements and gives consistent responses across all interactions.